**A vendor's setup form wants "your Anthropic key" for Compliance API calls. How do I tell from the string alone whether I've grabbed a usable one?**

Read the prefix, because it identifies the key type.

| Prefix | Key type | Calls `/v1/compliance/*`? |
| --- | --- | --- |
| `sk-ant-api01-...` | Compliance Access Key | Yes |
| `sk-ant-admin01-...` | Admin API key | Yes |
| `sk-ant-api03-...` | Regular Claude API key | No |

Look closely, since `api01` and `api03` differ by a single digit. The `sk-ant-api03-...` key authenticates calls to Claude models on the Claude API and doesn't authenticate Compliance API requests. On Claude Platform on AWS and on Claude Models on Google Cloud (Anthropic managed), you use the platform's credentials instead of any of these keys.